**Anthropic Java SDK 3.1.0**

Anthropic Java SDK 3.1.0 came out on 2026-10-21, the same day as version 3.0.0, and contained two features. On the client side, it added GraalVM native image support, for Java applications compiled ahead of time into native executables. On the API side, it extended user profiles with an enforcement status, actions and a filter.